Claude Opus 4.6 ranks second highest in base price when placed beside the four current Claude models. At $5 input and $25 output per million tokens, it is below Claude Fable 5.2 ($8 / $40). It is above Claude Opus 5.6 ($4 / $20), Claude Sonnet 5.6 ($2 / $10), and Claude Haiku 5.5 (from $0.10 / $0.50). All five share a 1M-token context window and a 128K max output on the synchronous Messages API.